**Q:** Resources applied, key in `.env`. How do I start one of the claude-quickstarts self-hosted poller demos and send it work?

**A:** Run `./start.sh` in the demo's directory and leave it running. It builds the image first, then starts the sandbox side, and healthy output ends with `polling env=env_...`. In `openshell/` it exits before the build if no gateway answers.

From a second terminal, create a Managed Agents session with the `ant beta:sessions create ... --initial-event ...` command in that demo's README. The IDs come from `claude-lock.json`, read with the `jq` lines the README gives. For `docker-memory/`, the command also takes `--resource "{type: memory_store, ...}"`, and `archil/` wraps session creation in `./fanout.sh`.